**`pptx` paired with a brand guidelines skill**

`pptx` is Anthropic's pre-built PowerPoint skill, and the Claude Cookbook tutorial of October 15, 2025 attaches it next to a custom brand guidelines skill to generate a branded deck. The user message, sent through the Python SDK's `client.beta.messages.create`, spells out what each slide contains and tells Claude to apply the brand standards:

```text
Create a 3-slide PowerPoint presentation following Acme Corporation brand guidelines:
Slide 1: Title slide for "Q4 2025 Results"
Slide 2: Revenue Overview with a chart showing Q1-Q4 growth
Slide 3: Key Achievements (3 bullet points)
Apply all brand colors, fonts, and formatting standards.
```